A wedding-planning app runs three features on Claude, each in its own workspace: vendor matching, seating charts and invitation wording. All three are meant to use the company's encryption key. A developer drafts a restriction for the key and enters only two IDs, figuring that the third workspace can be sorted out later.

That draft would shut out invitation wording. Once an AWS KMS key policy for Anthropic's customer-managed encryption key (CMEK) setup carries the optional workspace condition, a workspace that isn't listed can't use the key. The list needs the compartment ID, which identifies a workspace in the policy, of every workspace that uses the key:

```json
"StringEqualsIfExists": {
  "kms:EncryptionContext:anthropic:compartment_uuid": [
    "<VENDOR_COMPARTMENT_UUID>",
    "<SEATING_COMPARTMENT_UUID>",
    "<INVITATION_COMPARTMENT_UUID>"
  ]
}
```

This block sits in the `Condition` of the `AllowAnthropicCMEKCrypto` statement. Each ID must be there before the key is attached to that workspace.